Concert-ticketing support runs through Claude, which in one turn reads a venue's web page, calls a seat-map function and calls an order-lookup function. The order lookup returns nothing, so the code leaves it out of its reply, and the Claude API responds:

```text
`tool_use` ids were found without `tool_result` blocks immediately after: toolu_01PjgRJLbXrXEMZwDNYLnBqk. Each `tool_use` block must have a corresponding `tool_result` block in the next message.
```

This is the client tool error, about tools that the app's code runs. In a turn mixing server and client tools, three mistakes trigger it: content placed before the results, answers for only some `tool_use` IDs, or no `tool_result` blocks at all. The request fails here earlier than it would on the error about an unresolved server tool call. The next user message needs one `tool_result` per `tool_use` block, order lookup included, and nothing else.